**Who said the line about a team of five feeling like a team of 15 with Claude?**

That was Jay Martin, Marketing and Communications Manager at Montgomery County Food Bank in Texas, quoted in Anthropic's customer case study on the organization. His full statement reads: "If you want your team of five to feel like a team of 15, use Claude. It allows more focused and precise work." Martin was an early adopter of Claude at the food bank, which has a staff of 46. He told President and CEO Scott Burns about Claude's rising capability when Claude Opus 4 arrived, and the food bank signed up for a nonprofit license.